Mei wants her drone-mapping startup's coding agent on Claude Fable 5.2, but a trial at standard settings cost more per fix than Claude Fable 5.1 did. She assumes she must pay more or stay behind.

Effort, the per-request setting that trades intelligence for cost, offers a third option. Anthropic tested on 463 of the 478 problems in its SWE-bench Pro subset, those whose reference solutions also pass with no network access:

| Model | Effort | Solved | Per solved task |
| --- | --- | --- | --- |
| Fable 5.2 | `high` (Messages API default) | 96.3% | $1.39 USD |
| Fable 5.2 | `low` | 94.6% | $0.39 USD |
| Fable 5.1 | default | 92.4% | $1.17 USD |

Fable 5.2 at `low` solved more than Fable 5.1 for about a third of the cost. Fable 5.2 has data retention requirements to check before use, and Mei should test `low` on her own tasks.